**Q: Before sorting research notes into groups, I should set up my categories first, like "pricing" and "onboarding," right? That's how I assumed Anthropic's synthesize-research skill works.**

No. For affinity mapping, the method of clustering research notes by similarity, the synthesize-research skill in Anthropic's product-management plugin says the opposite: "Do not pre-define categories — let them emerge from the data." You group related notes first and name the clusters afterward. Two other rules go with this. Each note carries a single observation, so separate insights are never combined on one note. Notes should also move freely between clusters, since in the skill's words, "The first grouping is rarely the best."